**Keeping our configuration, refusing everyone else's**

A media company manages Claude Desktop through the Enterprise Admin Console. Its freelancers use company laptops and also belong to other organizations. The administrator wants the laptops to accept his company's central configuration and nobody else's, without disturbing staff who are already set up.

Setting `forceLoginOrgUUID` to the company's Claude organization ID in the device's managed profile does this, on Claude Desktop 2.37337.0 or later. The app ignores the admin console configuration of any other organization, and devices already on the company's configuration stay on it. `deploymentMode` wouldn't suit him, because it makes the app ignore the admin console altogether.

Two details deserve a check. If the profile also sets an inference provider, the device runs on that provider unless a user signs in with a claude.ai account. If it sets only app-behavior keys, adding this key changes which settings apply.